A generated protocol draft is not an approval. It carries no official FDA or IRB determination, it is not medical, legal or regulatory advice, and it promises neither regulatory nor clinical success. Professional biostatistician review and an FDA Pre-Submission meeting are not replaced by it either. What the user receives is only a preliminary clinical study protocol, built on NIH/FDA guidelines and similar trials. These limits are the ones stated in the disclaimer of the clinical-trial-protocol skill, found in the anthropics/healthcare repository on GitHub.